# The life of a community skill under `legal-builder-hub`

`legal-builder-hub` is the plugin in Anthropic's Claude for Legal repository that vets community-written legal skills. Its checks apply at different moments in a skill's life.

**Before publication.** The README advises anyone who builds for lawyers to run `/legal-builder-hub:skills-qa` against their own skill first. It is the same design review that the first-party Claude for Legal plugins go through.

**When a user seeks to install it.** The allowlist acts as a source gate over four things: registries, publishers, connectors and licenses. Its default is restrictive, and a user who wants permissive mode must choose it explicitly. Non-lawyers get no "install anyway" button and are sent to their attorney contact. A separate license gate applies a policy that depends on deployment context, meaning whether the use is personal, firm-internal or product-embedding.

**On every install.** The security review scans for hidden content, detects injection and performs a structural trust check. The install log keeps an auditable record of what is installed, from where, under what license and with what review verdict.

**At invocation.** Some skills bundle reference content such as regulations, statutes or procedures. The freshness gate tracks whether that content has passed its verification window and warns the user when the skill is invoked.

**At update.** The plugin scans the skill again. The README's illustration is a skill that was clean at v1.0 and poisoned at v1.1, which it says the re-scan catches.